**Inheritance and replacement: how a session's configuration is resolved**

In Claude Managed Agents, which is in beta (header `managed-agents-2026-04-01`), an agent is a versioned resource that defines how Claude behaves, and a session is one instance of that agent inside an environment. A developer who wants one session to differ from its agent, for example to try another model or to grant an additional tool, does not need a new agent version. The create request can carry `agent` as an object whose `type` is `agent_with_overrides`. Whatever that object changes belongs to the new session alone. The stored agent is not edited, and every other session built on it is unaffected.

Resolution happens field by field across five fields: `model`, `system`, `tools`, `mcp_servers` and `skills`. A field that is absent from the object is inherited from the agent version that the session references. A field that carries a value replaces the agent's value whole, with no merging.

Replacement has two practical consequences. The first concerns lists: if the agent has three tools and the session needs a fourth, the `tools` override has to name all four.

The second concerns the `model` object, which is also swapped out as a unit, so the agent's settings inside it do not survive. An override that says nothing about `effort` leaves the session at the default effort level of the model it names. An override that says nothing about `inference_geo`, the setting that pins the geography serving model requests, removes the agent's pin, and the session then follows the workspace's `default_inference_geo`. To keep either setting, write it again inside the overriding `model` object.